When a user wants Claude to show a portfolio's opportunities or explain why a particular fund is flagged, the answer comes from reviewing the opportunity checks that were returned for the portfolio, along with fund-health details, Funds to Explore and approved follow-up links. In the BlackRock Advisor Center plugin, this review is the work of the skill named `portfolio-observations-and-opportunities`.